**`klaviyo-campaign-drafts`**

`klaviyo-campaign-drafts` is a skill that drafts a Klaviyo email campaign or newsletter. It comes with Klaviyo Skills – Automations.app, a plugin that can be added to Claude from the Claude plugin marketplace. Per the plugin's listing, a draft includes five components: copy, targeting, exclusions, dynamic fallback and pre-send QA (quality assurance).